One consultancy builds customer-service agents for three furniture makers, and each client reaches Claude through a different cloud arrangement. The lead developer wants a single line in each infrastructure configuration that says where the resources live.

In the Anthropic Terraform provider (`anthropics/anthropic`, in beta), that line is the `platform` argument of the `provider "anthropic"` block. It takes one of these values for a cloud target:

- `platform = "aws"` selects Claude Platform on AWS.
- `platform = "google_cloud"` selects Claude Models on Google Cloud (Anthropic managed).
- `platform = "bedrock"` selects Claude Managed Agents on Amazon Bedrock.

The two Amazon values name separate products and need different companion arguments. With `"aws"`, the block also sets `aws_region`, `aws_account_id` and `workspace_id`. With `"bedrock"`, it sets `aws_region` and `aws_account_id`. The Google Cloud client's block adds `google_cloud_project` and `workspace_id`.